**Allow local MCP servers on Claude Code 2.1.331 to 2.1.334**

**Allow local MCP servers**, a switch on the Enterprise Admin Console's **Connectors** page, is ignored by Claude Code versions 2.1.331 to 2.1.334. Those versions do follow the JSON on the **Claude Code** page:

```json
{
  "allowManagedMcpServersOnly": true,
  "allowedMcpServers": [
    { "serverCommand": ["node", "/opt/example/mcp-server.js"] },
    { "serverUrl": "*" }
  ]
}
```

This JSON lets the listed server run and stops the other local servers that developers, projects, and plugins add. Keeping only `serverUrl` entries in the list stops the listed local server too.